**Feature categories in HIPAA-ready Claude Enterprise**

Enabling HIPAA on a Claude Enterprise plan doesn't place every feature under the organization's Business Associate Agreement (BAA). Each feature falls into one of three categories:

1. Covered by the BAA
2. Available but not covered
3. Disabled

Protected health information (PHI) should be processed only through features in the first category. Administrators therefore need to know where each feature falls and configure the workspace accordingly.